**`tool_input` on `claude_code.tool_result`**

`tool_input` holds the JSON-serialized arguments of a tool call, MCP tools included, on Claude Code's OpenTelemetry event `claude_code.tool_result`. It is emitted when `OTEL_LOG_TOOL_DETAILS=1` is set. Values over 512 characters, deep nesting and large collections are truncated, and the whole payload is bounded to about 4 K characters. On v2.1.332 or later, the `message` argument of `SendUserMessage` and of Cowork's `mcp__cowork__send_user_message` shows as `<N chars; not recorded>` unless response text is included, which `OTEL_LOG_ASSISTANT_RESPONSES=1` turns on.